A publishing house has just created a workspace for its new translation team. Hamid, who looks after its tooling, wants to put that one workspace on an existing trace export's list without resending everything already there.

The Claude API has an endpoint for this, Add a Telemetry Destination Workspace. A telemetry destination is an OpenTelemetry destination registered for the organization, and this call adds one workspace to its workspace list:

```
POST /v1/organizations/telemetry_destinations/{destination_id}/workspaces/{workspace_id}
```

Hamid puts the destination's ID and the new workspace's ID in the path. Workspace lists belong to `include` and `exclude` destinations and hold at most 1,000 workspaces. Adding one at a time is the alternative to replacing the entire list through an update to the destination.